**Is Keenable's keenable-web skill only for search, or can it read a URL I already have?**

It does both. According to the Keenable plugin's listing in the Claude marketplace, keenable-web searches and reads the web with Keenable, and getting the content of a known URL is one of its stated uses. The listing also recommends the skill when a task needs current information, sources for a claim, documentation, release notes, news, or prices. For work such as literature reviews or due diligence, where several sources are synthesized into a cited answer, the plugin has a separate skill named keenable-deep-research.